**Deciding whether the Eedi plugin fits a math task in Claude**

Eedi appears in the Claude marketplace on claude.com as a plugin, an addition that a user can attach to Claude through the "Add to Claude" link on its listing. The checks below compare a task with what that listing says the plugin offers.

*Is the subject math?* The listing describes the plugin as a way to access Eedi's math questions, which it calls "high quality." Math is the subject that it names.

*Do the questions need to match particular topics or standards?* According to the listing, users can quickly find questions aligned to their topics and standards, so a search of this kind is one of the plugin's stated uses.

*Is the goal a collection of quizzes?* Building sets of quizzes is also among the stated uses. A teacher who wants several quizzes for a class is asking for something that the listing covers.

*Does the task concern what students understand?* The listing says that the plugin can be used to reveal student strengths and misconceptions, that is, what students do well and which mistaken ideas they hold.

*Which tools come with it?* The plugin provides two, named `search_questions` and `get_questions`. Both names refer to questions, which matches the plugin's stated purpose of giving access to Eedi's math questions.

A task that involves finding aligned math questions, assembling quizzes, or looking at strengths and misconceptions falls within what Eedi's listing describes.